**Q: We're looking at supporting Sign in with Claude, and a number of our customers build on Claude Platform. Is there anything extra available for them?**

There is a billing option. According to Anthropic's December 16, 2026 beta announcement, developers whose customers use Claude Platform can also let eligible organizations link their billing. Two conditions come with it: the customers need to be using Claude Platform, and the linking is for eligible organizations. This is something a developer can offer in addition to Sign in with Claude, the feature that makes Claude a sign-in option for a plugin or for the login page of the developer's own app or website.